`skills.list` authorizes one route on Claude Models on Google Cloud (Anthropic managed), `GET /v1/skills`, while `skills.get` authorizes four:

```
GET /v1/skills/{skill_id}
GET /v1/skills/{skill_id}/versions
GET /v1/skills/{skill_id}/versions/{version}
GET /v1/skills/{skill_id}/versions/{version}/content
```

Both IAM permissions are read-only, and both are included in each predefined role: `roles/claude.admin`, `roles/claude.user` and `roles/claude.viewer`. A viewer can therefore read a skill version's content.